**Troubleshooting: "I want Claude to use my MCP feature on its own"**

**Symptom.** A developer has added a feature to a Model Context Protocol (MCP) server and wants Claude to reach for it whenever a task requires it. The feature was built as a resource or as a prompt.

**Cause.** The primitive doesn't match the goal. An MCP server has three core primitives, and each serves a different part of the application stack. Resources serve the app, prompts serve the users, and tools serve the model. A feature meant for Claude's own use belongs to the last group.

**Fix.** Implement the feature as a tool. Tools are functions that give Claude additional capabilities it can use autonomously, and they are controlled entirely by Claude. Two things follow from that:

- Claude decides when the function gets called.
- Claude uses the function's results directly in order to accomplish the task.

**What the corrected design looks like.** Consider a user who writes, "calculate the square root of 3 using JavaScript." The user has stated a task. Claude is the one that decides to use a JavaScript execution tool, and the tool runs the calculation. A capability built as an MCP tool follows this pattern, with the model making the choice to call it.

**Check before changing anything.** Confirm whom the feature is really meant to serve. If its purpose is to supply the app with data, a resource was the correct choice. If it exists for users to start themselves, a prompt was correct. Moving to a tool makes sense when the model is the party being served and Claude should be the one deciding when the function runs.